Nadia wanted to learn what her marketing team asks Claude, so she switched on export of people's messages. Her collector now also holds Claude's answers, project names, and local times, which she didn't expect.

That is how the `userPrompts` category of `otlpContentCapture`, the key that adds content to the telemetry export, works in Claude Desktop on third-party (3P). It captures user message text, conversation titles, and the names of users' projects. By default it also captures model responses, even if `assistantResponses` isn't listed, including the messages that Claude sends in the middle of a task.

A prompt from the Claude tab can also carry the user's time zone and local time, unless the **Location metadata** switch is off. Turning that switch off removes those two details from Nadia's data.